Olu, a cloud administrator, is asked why a teammate cannot work out how to authenticate when fetching an agent thread's history. The teammate has AWS credentials in environment variables but does not know which host to call or where each credential goes.

Anthropic's example for the beta List Session Thread Events endpoint of Claude Managed Agents on Amazon Bedrock answers both points. The request goes to the host `https://bedrock.$AWS_REGION.amazonaws.com`, with the region filled in. It is authenticated with AWS SigV4 request signing, set up through three curl options:

```bash
--aws-sigv4 "aws:amz:$AWS_REGION:bedrock" \
--user "$AWS_ACCESS_KEY_ID:$AWS_SECRET_ACCESS_KEY" \
-H "x-amz-security-token: $AWS_SESSION_TOKEN"
```

The `--aws-sigv4` option names the region and `bedrock`. The access key ID and secret access key travel together through `--user`, separated by a colon. The session token goes in its own `x-amz-security-token` header. Olu points out that `$AWS_REGION` appears twice, once in the host and once in the signing string.